**Entertainment prompt in a video script routing workflow**

The Entertainment prompt is a sample specialized prompt from a routing workflow, in which an application classifies a video topic and then gives Claude the instructions written for that class. Its wording could be:

```
Write a high-energy, culturally-relevant script about [TOPIC] using trendy language and engaging hooks that balance entertainment value with insider insights.
```

The user's subject replaces `[TOPIC]`. Topics placed in the Entertainment category are processed with this prompt instead of one written for another genre, such as Educational.